To spot unusual spikes in activity, the TRES Finance plugin for Claude Code has Claude look at transaction volume per day or week. The checklist that includes this step also asks for the five largest transactions by fiat value, the split between internal and external transactions, a count and list of anything left unclassified, totals by classification such as trade, transfer, fee, deposit and withdrawal, and the overall count and date range. The tres-report-analyzer skill's playbook applies it to the TRES Transaction Ledger report, `BASIC_RAW_TRANSACTIONS`.